**Q: What if my effect size guess turns out to be off? Does the clinical-trial-protocol skill test how fragile the sample size is?**

It does, through three sensitivity analyses in Section 9.2. The clinical-trial-protocol skill in Anthropic's anthropics/healthcare repository recalculates N per arm under each of these alternative scenarios:

1. Effect size reduced by 20% (× 0.8), with a statement of whether the study remains adequately powered.
2. Effect size increased by 20% (× 1.2), with a statement of the increased power.
3. Standard deviation increased by 20% (× 1.2), with a statement of the impact on power.

The template's conclusion calls the proposed sample size robust to moderate deviations, and warns that the study may be underpowered or overpowered if the actual effect size or variance differs substantially from the assumptions.